**Q: Admin here. Need to limit which hooks fire in Claude Code and where HTTP hooks can point. Keys?**

Two keys in Claude Code managed settings handle hook restrictions. `allowManagedHooksOnly` restricts which hooks run, and `allowedHttpHookUrls` restricts the URLs that HTTP hooks can use.

Managed settings are your organization's policy for Claude Code. They take precedence over local developer configuration, and you deliver them from the Claude admin console, your MDM system, or a file on disk.

A related control is `strictPluginOnlyCustomization`, which blocks hooks from user and project sources along with skills, agents, and MCP servers from those sources.